Tracking a price, spotting a price drop or following availability means checking the same URL repeatedly. TinyFish, a web toolkit plugin in the Claude marketplace, handles this with recurring monitors, and TinyFish Monitors can also follow a topic across the web over time or detect changes on any page. These capabilities are reached through the plugin's tinyfish-monitor component.